**The Python MCP client tutorial sets a token cap of 10000. My chatbot's answers are short and I never turned thinking on, so can't I slash that number?**

Be careful, because the cap covers more than the visible answer. The Model Context Protocol (MCP) client tutorial for Python, docs version 2026-07-28, defines these constants:

```python
ANTHROPIC_MODEL = "claude-haiku-5-5"
MAX_TOKENS = 10000
MAX_TOOL_TURNS = 10
```

The model `claude-haiku-5-5` thinks adaptively unless it is told otherwise, so not having turned thinking on doesn't mean it is off. The `max_tokens` value caps thinking plus the reply together. Whatever number you choose has to leave room for both, which is the reasoning behind `MAX_TOKENS = 10000`.